**Q: Picked "remove" on exit, but Claude Code printed `Worktree kept at` and the directory's still there. Why?**

Claude Code found another session in that worktree. When you exit an interactive session in a worktree Claude created with git, and a different session is also in it, the worktree directory and its branch both stay, even if you chose removal.

This differs from the usual outcome, where choosing remove deletes the worktree directory and its branch along with the work in them. Read the `Worktree kept at` message that Claude Code shows and follow it.